**Q: Since the Compliance API returns sessions from scheduled runs, I take it there's a matching task resource I can look up, plus some change history?**

Neither exists. The Compliance API has no endpoint that lists scheduled tasks, none that retrieves a single task, and none that deletes one. Change history is missing too: the Activity Feed does not record a user creating, editing, or deleting a task.

What a Claude Enterprise organization can get is the sessions. The remote session list, part of a read-only endpoint family, returns cloud runs of Cowork scheduled tasks, though not most runs of Claude Code cloud scheduled tasks. Those sessions are deleted when a user deletes the task that started them.